integrator.io is Celigo's product, and Celigo describes it as "an intelligent automation platform built for limitless scale and mission critical use cases, from deterministic to fully agentic." The description appears in the listing for the Celigo connector in the Claude marketplace on claude.com, and the claims about scale and range are Celigo's own.